**How do I get at the arguments Claude passed to my tool in Go? I expected `block.Input` to be a ready-made map.**

`block.Input` is a `json.RawMessage`, not a parsed value, so you decode the arguments yourself. With the Anthropic Go SDK, switch to the `anthropic.ToolUseBlock` variant (the tool call), take its raw input string from `variant.JSON.Input.Raw()`, and unmarshal it into a struct whose `json` tags match your schema's property names:

```go
switch variant := block.AsAny().(type) {
case anthropic.ToolUseBlock:
    var in struct {
        A int `json:"a"`
        B int `json:"b"`
    }
    if err := json.Unmarshal([]byte(variant.JSON.Input.Raw()), &in); err != nil {
        log.Fatal(err)
    }
    fmt.Println(in.A + in.B)
}
```

`Raw()` returns a string, hence the `[]byte` conversion.